**Where each job lives in the Zoom Video SDK WPF sample**

To find the code that handles `BitmapSource` (WPF's image type for video frames) in the Zoom Video SDK Windows .NET quickstart, open `ZoomSDKInterop.cs`, the interop written specifically for WPF. Window layout is declared in XAML in `MainWindow.xaml`. The code-behind that relies on the `Dispatcher` for UI-thread work is `MainWindow.xaml.cs`, and the application's entry point is `App.xaml`. All four files belong to the `ZoomVideoSDK.WPF` project, according to the UI Integration Guide for Zoom Video SDK Windows in the Zoom plugin of Anthropic's knowledge-work-plugins repository.